While packaging software for an agency rollout, a release technician finds a Claude Desktop installer that someone saved to a shared drive a while ago, and wonders whether it will do for connecting to Claude for Government.

The version number decides it. For Claude for Government, deploy Claude Desktop 3.1623.4 or later. If the saved installer is older, the technician should fetch a current one. The macOS deployment guide and the Windows deployment guide on support.claude.com cover where to download the installer and how to distribute it.

The target machines need checking as well, because each device must meet Claude Desktop's system requirements, which list the macOS and Windows device requirements. For a Windows fleet, the technician should also work through the Windows fleet checklist before deploying.